Reliable knowledge cutoff, as a Claude model specification, is the date through which the model's knowledge is most extensive and reliable.

| Model | Reliable knowledge cutoff |
| :-- | :-- |
| Claude Fable 5.1 | June 2026 |
| Claude Fable 5.2 | June 2026 |
| Claude Haiku 5.5 | June 2026 |
| Claude Opus 5.6 | October 2026 |
| Claude Sonnet 5.6 | October 2026 |

The training data cutoff is a separate specification, and for Claude Fable 5.1 it is also June 2026.